On calm days, a wedding planner's home-built weather tool reports a failure. Her nephew wrote it in Ruby and treated "nothing found" like a broken request, so she cannot tell good weather from an outage.

The `get_alerts` tool in the Model Context Protocol (MCP) weather tutorial, written with the Ruby MCP SDK, keeps the two apart. Having no alerts is an empty list, not an error. The tool returns a normal response with a plain message as text and an empty `alerts` array as structured content, the JSON form of the result:

```ruby
text = if alerts.empty?
  "No active alerts for #{state_code}."
else
  alerts.map { |alert| format_alert(alert) }.join("\n---\n")
end

MCP::Tool::Response.new(
  [{ type: "text", text: text }],
  structured_content: { alerts: alerts }
)
```

`format_alert` is the tutorial's helper that renders one alert as text. The empty array fits the tool's output schema, which describes `alerts` as "Active alerts, empty if there are none". An error result is returned only when the alerts cannot be fetched.